**I toggled an app off in my chat's Connectors menu, so I thought Claude was done with it for good. A friend says that's not a real disconnect. Who's right, and how do I remove it fully?**

Your friend is right. The toggle you reach through the "+" in the lower left of a chat disables a connected app for that one conversation only. To disconnect an app from Claude entirely:

1. Go to Customize > Connectors.
2. Find the app.
3. Disconnect it.

Claude stops accessing the app immediately once you do this. You can disconnect a connected app, such as Spotify or Instacart, at any time.